Keeping sensitive text off disk while testing a Claude application on real inputs is possible by committing only identifiers and letting the eval runner retrieve each input at run time. Alternatively, the owner pulls a sample and anonymizes it personally. A third route substitutes the identifying content in every input while preserving its shape and difficulty, and the owner sees these rewrites before they are used. In `/claude-api build-eval`, these are the options for production logs subject to forced deletion or holding PII barred from the repo.